**A tag vanished after preparing an Azure key for Claude**

Say your key carried `env=prod`, and after you added Anthropic's organization tag for customer-managed encryption keys (CMEK) in Claude it's gone, while the key now permits only wrapping and unwrapping. Both outcomes are expected. Tags on the current version get replaced unless repeated as `name=value`, and the allowed operations shrink to `wrapKey` and `unwrapKey`. The command responsible is `az keyvault key set-attributes`, and this version would have kept the tag:

```bash
az keyvault key set-attributes --vault-name <your-vault-name> --name <your-key-name> \
  --ops wrapKey unwrapKey --tags env=prod anthropic-org-<ORGANIZATION_UUID>=true
```